`disabledMcpjsonServers` wins over both Claude Code settings that approve MCP servers from a project's `.mcp.json` file. Those two are `enabledMcpjsonServers`, which approves servers by name, and `enableAllProjectMcpServers`, which approves all of them. A server on the disabled list stays rejected whichever approval also covers it. With the settings below, `filesystem` is rejected even though every project server is otherwise approved.

```json
{
  "enableAllProjectMcpServers": true,
  "disabledMcpjsonServers": ["filesystem"]
}
```